Aiko coordinates a support team spread across Tokyo, Berlin and Denver. Whenever she plans a handover meeting with help from a language model, she keeps a conversion website open in another tab and types each local hour into the chat herself.

The Time server is built for this. It is one of the current official reference servers for the Model Context Protocol (MCP), whose servers let Large Language Models securely access tools and data sources. Time provides time and timezone conversion capabilities, so the model gets a tool for the conversions Aiko has been doing in a separate tab. The code sits in the `modelcontextprotocol/servers` GitHub repository at `src/time`. To use it with Claude, she adds it to her configuration as a named entry under the `mcpServers` key.